# Illustrative Postmortem: A Verifier That Guessed the Version Byte

**Context.** A team's nightly job rebuilds each Access Transparency event from the Activity Feed into a leaf entry (a version byte plus canonical JSON), hashes it, and checks the hash against an inclusion proof from Anthropic's transparency log (beta, Compliance API).

**What happened.** Recent events that lacked `user_profile_id` all began to fail, while events carrying it passed.

**Cause.** The job chose one version per event, in Python:

```python
version = 0x02 if "user_profile_id" in event else 0x01
```

The author knew that the two field sets differ only in `user_profile_id`, the ID of the user profile under which the accessed or preserved data was created. It is optional in `0x02`, and `0x01` has no optional field. The error was inferring the version from the event. After a log starts writing a version, each new leaf uses it until the next one begins, so events without the field were being stored as `0x02` leaves.

**Why the API could not settle it.** The feed and the proof endpoints do not report a leaf's version; only the leaf's own bytes in an entry bundle show it.

**Fix.** Try every version whose fields cover all optional fields served as strings, and no others. A match on any candidate verifies the event.

```python
upid = event.get("user_profile_id")
if upid is not None and not isinstance(upid, str):
    raise ValueError("reject event")
versions = [0x02] if isinstance(upid, str) else [0x01, 0x02]
```

**Regression tests.** The example event `activity_01GPXmAhizavrUuoXNn3tzeA` must yield two candidates, `6ro7vTcFq+sYDZiiGvZaFetUIoMSLig3DGDrCKK1HFU=` (`0x01`) and `1iKC1LbEakcNTfp8OwW4LtItQu4+/K/pzaDDLVIA5XE=` (`0x02`). With `user_profile_id` set to `uprof_01H7Z9W1CEpdPaGUP2rbg1XD`, it must yield only `onAlpkDfdXmHPvbffiTpHAgBacf/mJCzTfNDibDrYp4=`.